Finance at a concert-ticketing company approved $500 and three days for making its Claude API seat-finder chat faster. The developer read that as permission for each conversation to cost more afterward, too.

Those are two separate decisions in a measured latency search. The budget for measuring is set in dollars and time, and it pays for either the whole plan or a smaller one with a note of what it leaves out. The cost limit per task caps what a single task may cost. It matters because the plan puts paid levers, speed changes that cost extra, on the table.

A budget for measuring is not a cost limit per task. The $500 and three days settle only the first question, so the developer still has to ask finance about the second. Both decisions go with the plan unless the request or an earlier answer has already settled them.